A regional theater is cataloging its costume archive with Claude. The developer submits all the garments in one bulk job and has two scheduling questions from the wardrobe manager: how soon can the descriptions be promised, and how long can the download wait while the company is on tour?

The Message Batches API, which runs Messages API requests asynchronously, has three timing figures. Most batches complete within 1 hour. The maximum is 24 hours, so that is the safe figure to promise. Results remain available for 29 days.

The 29 days count from the batch's creation, not from its completion. A batch that takes a full day to finish has already used up one of those days. The theater's Go service should therefore note the submission date, and call the Go SDK's `client.Messages.Batches.ResultsStreaming` to copy the descriptions into its own database before the window closes.